A definition message, the `role: "system"` message that defines a tool by value under the Claude API beta `inline-tools-2026-09-15`, becomes a permanent part of the conversation history. Preserved thinking checks that the history before a replayed `thinking` block is unchanged, and rewording or deleting the message is an edit like any other. The message also outlives its tool, staying in place after a replacement or a withdrawal. If the definition uses a dated tool `type` that needs its own beta header, that header goes on every later request of the conversation.